Prompt caching came with two headline numbers when Anthropic released its Claude API beta on August 14, 2024. Caching and reusing prompts was stated to lower costs by up to 90 percent and to lower latency by up to 80 percent. Both figures were upper bounds, not guaranteed savings. The price of a cache read differs by model, so no single figure holds for every Claude model.